**A plugin you never call by name**

Amara writes firmware and installed a Claude Code plugin that reports code errors and helps jump to definitions. She never types a command for it, so she expects Claude Code to label it abandoned and worries that a teammate will tell her to remove it.

Her plugin is an LSP plugin, meaning it supplies a language server. Claude Code counts a plugin's language server as used whenever it delivers diagnostics or answers a code navigation request. An LSP plugin whose server is active in her sessions therefore isn't listed as unused.

To confirm, Amara runs `/plugin` at the Claude Code prompt and opens the **Installed** tab. The **Not used recently** header there holds enabled marketplace plugins that the user installed and left unused for at least 14 days and 10 sessions. While her server keeps working, her plugin stays out of that group.